Finding out what a Claude Code cloud scheduled task did on a past run takes two steps on v2.1.227 or later. First fetch the task's recent runs, then pass one run's identifier from that result as `session_id` to read its log. When results span several pages, `cursor` moves through them in both steps.

```typescript
const runs = { action: "list_runs", trigger_id: "<trigger id>" };
const log = { action: "get_run_log", session_id: "<session id from list_runs>" };
```

These are the `list_runs` and `get_run_log` actions of `RemoteTrigger`, typed in the TypeScript Agent SDK.